ASAPP's Claude-powered customer service is listed in Anthropic's case study as supporting 61 languages without additional training. The figure appears among the headline numbers of that Claude Platform case study. ASAPP is a company that applies AI to contact centers, and it uses Claude for its customer service solutions, including its GenerativeAgent product.